A limit of 50,000 characters applies to the accessibility tree that the Claude Messages API browser toolset can return for a page. Past that size, the remedy is to read only a subtree by passing `ref`, or to lower `depth`. The structured tree supplies element references such as [ref_7], which serve as targets for subsequent actions. The tool that produces it is `read_page`.

```json
{ "depth": 8 }
```